**Step 12 of supplier-quote-request: the comparison tables**

Step 12 of the supplier-quote-request skill in Claude for Manufacturing builds one comparison table for each quantity break. A table covers unit and extended price, tooling, MOQ (minimum order quantity), lead time, clauses, exceptions and validity, and has a Source column that names each bid's file. Code computes the tables over the supplier bid records, and a figures block accompanies them. Where a bid lacks a value, the table shows *not stated* and never a zero.